The DevOps lead at a game studio wants requests for one connection into the studio's private network to carry an extra beta header value. He worries that editing the setting will tear down a connection that people are using, and he is unsure which values are already sent.

His resource is `anthropic_beta_tunnel` in the Anthropic Terraform provider, which manages an MCP tunnel so that Anthropic can reach MCP servers inside a private network. The setting is `betas`, an optional list of strings holding values to send in the `anthropic-beta` header.

The values in this list are additions. `mcp-tunnels-2026-06-22` is always sent, and so are the values in the provider's own `betas`. As for his worry, changing only this list updates the resource in place, so the tunnel is not destroyed and re-created.